A gift shop owner hasn't linked any of her tools to Claude. She assumes that a weekly sales report is out of reach until she does.

It is not. The report-builder skill in Anthropic's Small Business plugin says that "No connectors at all is a supported path, not a failure." Claude asks her for a CSV or XLSX export, reads it, and builds the identical report from the file. The skill even supplies plain wording for the request: "I don't see a connected data source. Export the sales report from your system and drop it here — I'll build the same report from that." It notes that owners with tool sprawl, meaning many scattered tools, live in this mode, and it holds that the report is just as good.